**Knowing when a Zoom recording, transcript or user changes**

An app waiting for a Zoom cloud recording to be ready should handle the webhook event `recording.completed`; one waiting for the transcript needs the separate event `recording.transcript_completed`. For following users, Zoom reports a new user with `user.created`, an updated user with `user.updated` and a removed user with `user.deleted`. These are the recording and user entries in the common event types table of the partner-built Zoom plugin's webhook server example.